Sending only the files you changed is a mistake when updating a custom Agent Skill on the Claude API: nothing is carried over from earlier versions, and the omitted files are missing from the result. Each update has to include the complete file set, unchanged files too, because versions are whole snapshots. The Python SDK call for this is `skills.versions.create`, shown here re-uploading all of `financial_skill/`:

```python
import anthropic
from anthropic.lib import files_from_dir

client = anthropic.Anthropic()
client.skills.versions.create(
    skill_id="skill_01AbCdEfGhIjKlMnOpQrStUv",
    files=files_from_dir("financial_skill"),
)
```